**Q: I'm new to this and curious about real experience. What have StriveTogether and Start Early said about Claude's nonprofit skills?**

Both are quoted on Anthropic's Claude for Nonprofits page, which describes ready-made skills for marketing, hiring, fundraising, and donor relations. StriveTogether called the nonprofit skills a helpful administrative tool. It said they help it find funding opportunities, connect a funder's goals to its programmatic work, and pull relationship history from its CRM, which leaves more time for strengthening relationships. Start Early said Claude first helped its staff save time on tasks like formatting. It said the nonprofit skills take that further by offering a vision of how AI can support whole workflows instead of single tasks.